A developer is building an agent that migrates an old warehouse inventory database to a new schema. The agent handles routine steps well, but it sometimes starts with a poor plan or repeats the same failing fix. Her workaround is to stop the session, paste the transcript into another model, and feed the suggestions back by hand.

Claude Managed Agents (beta) has a built-in feature for this, the advisor. An advisor is a model that the session's primary thread, where the main agent runs, can consult in the middle of a turn. It offers strategic guidance: planning an approach, getting unstuck, or reviewing work before finishing. Those uses match her trouble spots in the migration. She enables it in the agent's `multiagent` block:

```json
{"type": "multiagent_20261001", "advisor": {"type": "enabled", "model": "claude-opus-5-6"}}
```

The agent's own model must not be more capable than the advisor named there.